While a drone-survey company takes inventory of its Claude credentials, the count keeps changing because engineers are still making new ones. The person running the inventory wants creation paused everywhere, and afterward blocked in just the default workspace.

Both steps are settings on the Security page of the Claude Console (`platform.claude.com/settings/security`), where an organization admin can turn off API key creation.

For the pause, the admin switches off **Allow creating new API keys**, which governs the whole organization. For the narrower rule, the setting to switch off is **Allow creating new API keys in default workspace**, which affects only keys scoped to the default workspace.

An engineer who then finds **Create key** missing or disabled should go to an organization admin, who can change the settings or create a service account key for the workload.